A headroom report for a Claude workspace needs all the limits in force, not just the ones overridden there. One listing in the Rate Limits API (Admin API) provides them, and the Python SDK pulls additional pages as the loop advances:

```python
import anthropic

client = anthropic.Anthropic()

for entry in client.organization.workspaces.rate_limits.list(
    "wrkspc_01JwQvzr7rXLA5AGx3HKfFUJ",
    include_inherited=True,
):
    values = {limit.type: limit.value for limit in entry.limits}
    print(entry.group.type, entry.models, values)
```

The switch is `include_inherited`, written `include_inherited=true` as a query parameter on `/v1/organizations/workspaces/{workspace_id}/rate_limits`.